**Q: How would I describe a "show me what's booked on this day" function to Claude when my agent already has one tool defined?**

Add a second entry to the `tools` array that you already send with Claude API requests. The entry has a `name`, a `description` of what the tool does, and an `input_schema`, which is a JSON Schema object describing the arguments. Anthropic's Python agent tutorial defines this kind of lookup as follows:

```python
{
    "name": "list_calendar_events",
    "description": "List all calendar events on a given date.",
    "input_schema": {
        "type": "object",
        "properties": {
            "date": {"type": "string", "format": "date"},
        },
        "required": ["date"],
    },
}
```

It takes a single required argument, `date`, a string with the `date` format. Placed beside the existing definition, it gives the agent a second capability, and your own code needs to execute it when Claude calls it.